# Code review: an MCP allowlist meant to cover Claude Code and Claude Desktop

The change under review restricts Model Context Protocol (MCP) servers. Its author wants the list to govern Claude Code and also `internal-tool`, a server that users add in `claude_desktop_config.json`. The plan is to ship it as a gateway policy.

```json
{
  "allowedMcpServers": [
    { "serverUrl": "https://*.internal.example.com/*" },
    { "serverCommand": ["python", "/usr/local/bin/approved-server.py"] },
    { "serverName": "internal-tool" }
  ]
}
```

**Comment 1: the allowlist isn't locked.** Add `"allowManagedMcpServersOnly": true` beside `allowedMcpServers` in the managed settings file, so that no allowlist outside managed settings counts. The key is ignored anywhere other than a managed settings source. Users will still be able to block servers on their side through `deniedMcpServers` in user settings.

**Comment 2: the name entry won't allow the Desktop server.** For servers users add to Claude Desktop, a `serverName` entry allows a server only if the allowlist contains no `serverCommand` entries, and this one contains one. Replace the name with a `serverCommand` entry for the command that starts `internal-tool`. A denylist is more flexible and accepts either type.

**Comment 3: the delivery route is wrong for Desktop.** Claude Desktop doesn't read these lists or `allowManagedMcpServersOnly` from a gateway policy or a `policyHelper`. Move all of them to the managed settings source that ranks highest. The check needs Claude Desktop v5.1231.0 or later, and by default it runs in local Code tab sessions, not Chat or Cowork.

**Comment 4: base the list on real usage.** Before merging, configure OpenTelemetry export in Claude Code and set `OTEL_LOG_TOOL_DETAILS=1`. MCP server and tool names will then appear in tool events and on the cost and token counters, and the collector can aggregate them to show which servers are in use.